**Removing a tool from the primary thread's agent**

Removing a tool from the primary thread's agent in a Claude Managed Agents session with async tools closes a call to that tool that is waiting. The script that made the call continues. This differs from the other way the server closes calls, which is by ending a script and closing its open calls along with it. Scripts end, for example, when the agent ends them or at a `user.interrupt`, which ends all scripts on the threads it reaches.